A university research computing group has staff who sign in through Microsoft Entra ID. Its administrator, Pieter, would like them to use that same login for Claude Code, and he would prefer to stop leaving permanent keys on their laptops.

The Claude apps gateway, which Anthropic introduced on June 29, 2026 as a self-hosted control plane for Claude Code, handles identity this way. It acts as an OpenID Connect (OIDC) relying party, meaning it relies on an outside provider to confirm who a user is. It works against Google Workspace, Microsoft Entra ID, Okta, or any standards-compliant OIDC provider.

After authentication, the gateway issues a short-lived session, so no long-lived secrets sit on developer machines. To connect the two systems, Pieter points `gateway.yaml` at his OIDC issuer and registers one OIDC app in the identity provider.